A weather-alert service for farmers, written in Ruby, has been told to get Claude through the Google-managed offering on Google Cloud. The developer expects to drop the `anthropic` gem and write the HTTP calls from scratch.

The Anthropic Ruby SDK covers this platform. For Claude Models on Google Cloud (Google managed), the client class is `Anthropic::VertexClient`, and it requires the `googleauth` gem, so both gems go in the `Gemfile`:

```bash
bundle add anthropic
bundle add googleauth
```

The name deserves care, because the SDK has a second Google Cloud client. `Anthropic::GoogleCloudClient` serves Claude Models on Google Cloud (Anthropic managed), is in beta, and also needs `googleauth`. The gem dependency is the same for both, so it can't tell them apart. Who manages the offering decides the class, and for the Google-managed one the alert service uses `Anthropic::VertexClient`. The SDK itself needs Ruby 3.2.0 or higher.